Should Claude open a helper program and study it, or simply execute it? A developer at a sailing club faces this question while building a tool that processes mooring application PDFs. At present Claude reads the whole Python file each time before doing anything with a form.

The tool is an Agent Skill, meaning a `SKILL.md` instruction file plus bundled files such as scripts. For most utility scripts in an Agent Skill, execution is the preferred choice because it is more reliable and more efficient. Claude can run a bundled script without loading its contents into context, so the code spends no tokens in the context window that it shares with conversation history.

The developer words the instruction as a run request:

```markdown
Run `analyze_form.py` to extract fields
```

Reading a script as reference remains an option, suited to complex logic.